**We deploy one computer use app on several clouds. Can I keep a single `computer_20251124` config when we move to Claude Opus 5.5?**

A single config with that tool won't cover every platform. At the launch of Claude Opus 5.5 (`claude-opus-5-5`) on September 22, 2026, computer use differed by where you called the model:

- On the Claude API and Claude Models on Google Cloud (Google managed), the model required the `computer_toolset_20260801` toolset, and the earlier `computer_20251124` tool returned a 400 error.
- On Amazon Bedrock, `computer_20251124` kept working.

Your Bedrock deployment can stay on the earlier tool. The Claude API and Google-managed Google Cloud deployments need `computer_toolset_20260801` before you switch the model ID.